**Which events can an Anthropic organization webhook subscribe to? I want the exact strings.**

The `enabled_events` array of a Claude API organization webhook endpoint accepts seven values:

- `external_key.failed`
- `external_key.recovered`
- `external_storage.failed`
- `external_storage.recovered`
- `user_profile.enforcement_action_opened`
- `user_profile.enforcement_action_resolved`
- `user_profile.program_status_updated`

Two are `external_key` events, two are `external_storage` events and three are `user_profile` events. When you create the endpoint with `POST /v1/organizations/webhooks`, list at least one of them. This is a beta operation: it requires the `anthropic-beta: webhooks-2026-10-07` header, returns `404` until Anthropic turns it on for your organization, and isn't available to organizations with HIPAA readiness enabled.